On her first week as a platform intern, Aisha keeps a sticky note of shortcuts for exploring MCP servers in the terminal. The note misses the keys that only work on certain tabs, and pressing `Esc` to quit sometimes leaves the program running.

The MCP Inspector TUI, the Inspector's terminal interface, carries its own reference. Pressing `?` whenever no dialog is open shows the full keybinding help, including the keys specific to the active tab, and the same key hides it. If a dialog is on screen, she closes it before pressing `?`.

The quitting behavior is intended. Both `Esc` and `Ctrl+C` exit the TUI, but `Esc` closes an open dialog first. With a details dialog open, Aisha's first `Esc` dismisses the dialog, and the next one exits.